In Claude for Government, a **Claude Code** switch that is off for the user's tenant, organization, or directory group makes the command-line tool (early access) quit on launch or just after sign-in. An administrator enables the switch under Product availability on the **Config** page at whichever level disabled it, or, for the tenant level, chooses **Reset to default** so that organizations follow their own switches. The user then relaunches Claude Code. The exit message is `Cloud gateway <address> refused managed settings for this account (403): Claude Code may not be enabled for your organization`.